The rollout plan at a supermarket chain leaves three days for "Anthropic sign-off" before store managers start using a vendor's Claude-based shift-planning assistant under new data terms. The developer who drew up the plan has the vendor's link but hasn't opened it.

Three days is too short. The link opens the Verification Portal, which is Anthropic's site for applying to programs, and Anthropic reviews each application for zero data retention or Enterprise Frontier Safeguards (EFS, in beta). That review can take several weeks, so the schedule needs room for it.

Two other points matter before starting. The application is meant for established organizations that Anthropic can verify from public records. And the portal's wording differs from the developer's: wherever it says "platform" or "partner", it means the software vendor that sent the link.